Users of Aiko's note-taking app report an odd pattern. After they approve a new permission for one action on a protected MCP server, actions that worked a minute earlier start failing. Her code asks only for the newly demanded permission each time it sends the user back to log in.

This situation is the step-up authorization flow of MCP authorization (specification version 2026-07-28, HTTP-based transports), in which a client re-authorizes to gain additional scopes after the server names them in a `WWW-Authenticate` challenge. When re-authorizing, an MCP client SHOULD request the challenged scopes together with any scopes granted previously. The reason is exactly Aiko's symptom: asking for the new scopes alone can lose permissions that other operations need. Her fix is to keep track of the scopes already granted and send them along with the challenged ones.